To learn which company a user works for and what title they hold, Claude is directed by the Common Room plugin to begin with data that Common Room already has. Both the company name and the title are included in Common Room's `Me` object. Fetching that object is listed as step one for gathering company context in my-company-context.md, the plugin's reference file in Anthropic's knowledge-work-plugins GitHub repository.